**`programs.efs.features` after approval**

`programs.efs.features` shows what a customer's Enterprise Frontier Safeguards (EFS) approval covers on their Claude Platform user profile. For a customer that the platform marked for EFS, all four features usually become `active` within seconds of Anthropic's approval, though it can take a few minutes. The four are `data_retention_exemption`, `cmek`, `storage`, and `human_review_exemption`.